An MCP server shows up in two places when you create a Claude Managed Agents agent with `POST /v1/agents` under the `managed-agents-2026-04-01` beta. One is the declaration in `mcp_servers`, which gives the server a `name`:

```json
{ "type": "url", "name": "my-tools", "url": "https://my-mcp-server.example.com/sse" }
```

The other is an item in `tools` that repeats the name in `mcp_server_name` and has the type `mcp_toolset`:

```json
{ "type": "mcp_toolset", "mcp_server_name": "my-tools" }
```

An agent that also uses `agent_toolset_20260401` lists both toolsets side by side in one `tools` array.